**Q: My boss wants usage numbers from our Zoom sub accounts: meetings, webinars, billing, the lot. Which scope handles reports there?**

`report:master` is the classic OAuth scope described as "View sub account's report data". The Zoom plugin's `classic-scopes.md` reference, in Anthropic's `knowledge-work-plugins` repository, associates it with Get meeting reports and with meeting detail, participant, poll, Q&A, survey and activities reports. For webinars it lists detail, participant, poll and Q&A reports. The remaining APIs cover daily usage, cloud recording usage, telephone, billing, billing invoice, operation logs, remote support, sign-in and sign-out activity, upcoming events, and active or inactive host reports, along with Get history meeting and webinar list.